The customer support lead at a small software company never received her morning digest, and the test run shows a terse refusal from Slack. In the Daily brief quickstart (anthropics/claude-quickstarts, on Claude Managed Agents), three Slack errors each point to a different fix.

`not_authed` has two possible causes. One is that no vault, the resource holding the credentials, is attached: `vault_ids` is empty in `deployment.md`, and re-running `agents/setup.sh` repairs it. The other is that the credential's `allowed_hosts` does not include `slack.com`.

`invalid_auth` means the token is wrong.

`not_in_channel` means the bot is not in the channel, so she needs to invite it.

Reading the exact error name tells her whether to look at the vault setup, the token or the channel's membership.